`block.type` is what Python code should match on when it reads a Claude Messages API response with thinking on. Here `response` is the result of `client.messages.create`:

```python
for block in response.content:
    match block.type:
        case "thinking":
            print(f"\nThinking summary: {block.thinking}")
        case "text":
            print(f"\nResponse: {block.text}")
```

`thinking` blocks can come before `text` blocks, but adaptive thinking lets a model such as Claude Opus 5.6 skip thinking when a request doesn't need it, leaving no `thinking` block. An index into `content` is therefore unreliable.